`sandbox.network.allowManagedDomainsOnly` is a managed-only Claude Code key that locks another key. Any settings level can set `sandbox.network.allowedDomains`, but this lock makes the sandbox's network allowlist honor only managed allow entries, such as `allowedDomains` and `WebFetch(domain:...)` allow rules. Other domains are blocked automatically for sandboxed commands. It works only from a managed source, not from user or project settings files.

```json
{
  "sandbox": {
    "network": {
      "allowManagedDomainsOnly": true
    }
  }
}
```